`advisor` differs from the other two members of a `multiagent_20261001` config in Claude Managed Agents (beta). It defaults to disabled, and enabling it requires a `model`. The `workflows` and `subagents` members both default to enabled. In the agent definition below, which names only the type, workflows and subagents are therefore on and the advisor is off.

```json
{
  "multiagent": { "type": "multiagent_20261001" }
}
```